**Q: Which type builds the `params` value for a Claude batch request in Python? I went looking next to `Request` and came away unsure.**

Use `MessageCreateParamsNonStreaming`, which the Anthropic Python SDK provides in `anthropic.types.message_create_params`. That is a different module from `anthropic.types.messages.batch_create_params`, where the `Request` wrapper for the Message Batches API comes from.

```python
from anthropic.types.message_create_params import MessageCreateParamsNonStreaming

params = MessageCreateParamsNonStreaming(
    model="claude-opus-5-6",
    max_tokens=16000,
    messages=[{"role": "user", "content": "Explain quantum computing basics"}]
)
```

The fields are the Messages API parameters for a single request: here the model, the token limit and the conversation. Hand the value to `Request(custom_id="request-2", params=params)`. The "NonStreaming" in the name agrees with a batch rule, since a request in a batch can't set `stream`.